`custom_id` and `params` are the two top-level keys of every entry in the `requests` list that the Claude API Python SDK sends to the Message Batches API for PDF work. The first is a label, such as "my-second-request". The second contains `model`, `max_tokens` and `messages`. Below, `pdf_data` holds a base64-encoded PDF:

```python
entry = {
    "custom_id": "my-second-request",
    "params": {
        "model": "claude-opus-5-6",
        "max_tokens": 1024,
        "messages": [
            {
                "role": "user",
                "content": [
                    {
                        "type": "document",
                        "source": {
                            "type": "base64",
                            "media_type": "application/pdf",
                            "data": pdf_data,
                        },
                    },
                    {"type": "text", "text": "Extract 5 key insights from this document."},
                ],
            }
        ],
    },
}
```